**`programs.efs` on a user profile**

`programs.efs` (`Programs.Efs` in C# and Go) holds a customer's Enterprise Frontier Safeguards (EFS) status on their Claude Platform user profile. It is `null` if your organization isn't set up for programs or the customer isn't marked as eligible. That empty value is `None` in Python and Rust, `nil` in Ruby and `Optional.empty()` in Java. It doesn't say whether Anthropic declined the user profile. For a marked profile, a decline normally reads `rejected`.